**Questions and answers on everyday Claude Code environment variables**

**Why did prompt suggestions stop late in a busy day?**
Prompt suggestions are the grayed-out predictions in Claude Code's prompt input. Claude Code pauses them while the account is close to or at its usage limit. Setting `CLAUDE_CODE_ENABLE_PROMPT_SUGGESTION` to `true` keeps the pause from applying until the limit is reached.

**How can Claude Code read a larger file in full?**
File reads have a default token limit of at least 25,000 tokens. `CLAUDE_CODE_FILE_READ_MAX_OUTPUT_TOKENS` overrides that limit.

**Can a read ever go beyond the limit?**
Yes. When Claude makes the read with the `allow_large` parameter and the context window has room, the read can pass the limit.

**What saves a session that was launched from within another Claude Code session?**
`CLAUDE_CODE_FORCE_SESSION_PERSISTENCE=1`. With it, an interactive session started inside another Claude Code session is saved as usual, along with its prompt history.

**Why does struck-out text look like `~~text~~` on a remote machine?**
Claude Code shows the literal `~~` markers on terminals whose strikethrough support it has not auto-detected, which happens over SSH when `TERM_PROGRAM` is not forwarded. Provided the terminal does support strikethrough, `CLAUDE_CODE_FORCE_STRIKETHROUGH=1` forces the rendering in Claude's responses.

**How are these set?**
Assign them in the shell before launching `claude`. In Windows PowerShell, with an example limit:

```powershell
$env:CLAUDE_CODE_FILE_READ_MAX_OUTPUT_TOKENS = "50000"
$env:CLAUDE_CODE_ENABLE_PROMPT_SUGGESTION = "true"
claude
```

A variable set this way lasts for that terminal session.